An IT manager setting up a factory's AI tooling has no live link to the maintenance ticketing system and fears she is starting from a broken configuration. In Anthropic's claude-for-manufacturing plugin, the downtime record contract treats her situation as normal. Having no live CMMS connector, meaning no live connection to the system that holds maintenance work orders, is the default case. The reason is that Limble, the CMMS used as the worked example, is not one of the plugin's four supported connectors; it is added through `custom-connector`. Without a live link, the contract between `breakdown-diagnosis` and `daily-production-report` keeps the same shape, drawing on exported maintenance history, and the report discloses that the record is export-sourced.